**I keep finding fragments. What does the entire `messages.create` call look like when I want Claude to build a five-slide PowerPoint from Python?**

Here it is, using the Messages API with Anthropic's pre-built `pptx` Agent Skill and an already configured Python SDK `client`:

```python
response = client.messages.create(
    model="claude-opus-5-6",
    max_tokens=16000,
    container={
        "skills": [{"type": "anthropic", "skill_id": "pptx", "version": "latest"}]
    },
    messages=[
        {
            "role": "user",
            "content": "Create a presentation about renewable energy with 5 slides",
        }
    ],
    tools=[{"type": "code_execution_20260521", "name": "code_execution"}],
)
```

`container.skills` makes the PowerPoint Skill available, and `tools` enables code execution, which Skills require. The model must support that tool. The finished deck is saved as a file in the code execution container, and `response` carries a file ID that you use to download it through the Files API.